**Typical savings and average savings: the HLE case**

A speed technique can affect most tasks a little and a few tasks a lot. Anthropic's results on Humanity's Last Exam (HLE), a set of expert-written questions with exact answers, show the pattern. The technique tested adds a sentence saying time matters and an elapsed-time clock to the prompts of a Claude Opus 5.5 agent at `medium` effort.

For the single agent, the typical question, measured as the median of each question's ratio between configurations, took 14% less time at 9% lower cost. The averages moved much further: time fell 43% and cost fell 37%. The gap arises because the changes cut short a few very long questions, which weigh heavily in an average.

The effect on quality depended on the grader. With Claude Opus 5 as judge, the score was 0.9 points lower, which was not a clear change. A second grader, Claude Opus 4.6, put it 1.9 points lower.

Lowering effort gives a comparison. At `low` effort, the Claude Opus 5.5 agent took 30% less time on the typical HLE question than at `medium` and scored 3.4 points lower. Across benchmarks, `low` saved more and lost more: 13.3 points for 84% less time on the DRACO research benchmark, and 14.0 points for 47% less time on a physics problem set.

A team configuration, in which a lead can start helper agents, barely reacted on HLE. Its typical-question time changed by 3% or less, and its score showed no clear change.